`/design [brief]` is a Claude Code skill that drafts UI mockups, screen flows, landing pages, or posters. It lays them out as artboards on one canvas and publishes the result as a Claude Design artifact. Three conditions apply: Claude Code v2.1.265 or later, a session where artifacts are available, and an account where the Design template is available. Claude Desktop on a third-party provider has separate requirements.

```
/design a settings screen for a mobile banking app
```